`query()` in the TypeScript Claude Agent SDK can run an agent with its own commit rules. The rules go in `append` on the `claude_code` preset, empty `attribution` strings remove the `Co-Authored-By` trailer and pull request footer, and `includeGitInstructions: false` keeps Claude Code's commit workflow instructions from competing. After a run in a repository with staged changes, `git log -1` shows no trailer.

```typescript
import { query } from "@anthropic-ai/claude-agent-sdk";

for await (const message of query({
  prompt: "Commit the staged changes for ticket PROJ-142",
  options: {
    systemPrompt: {
      type: "preset",
      preset: "claude_code",
      append: "Write commit messages as: <ticket id>: <summary>. Add no trailers."
    },
    settings: {
      includeGitInstructions: false,
      attribution: { commit: "", pr: "" }
    },
    allowedTools: ["Bash(git commit *)"]
  }
})) {
  if (message.type === "result") console.log(message.subtype);
}
```